**Q: I sent timestamps with my local UTC offset to the Claude for Government Analytics API, expecting daily rows in local time. They weren't, and today was missing. Why?**

Daily rows (`time_bucket_width=1d`) in the Analytics API run from midnight to midnight UTC, whatever offset you send. The API also rounds both ends of the range down: to midnight UTC for daily rows, and to the hour otherwise. An `ending_at` of this afternoon therefore rounds down to the start of the UTC day, which leaves today out.

To include today in daily rows, set `ending_at` to tomorrow's date at `00:00:00Z`. On November 6, 2026, you would send:

```text
starting_at=2026-10-31T00:00:00Z&ending_at=2026-11-07T00:00:00Z&time_bucket_width=1d
```

The API is currently in beta.